To have `claude-opus-5-6` read a page and pull out its key findings, filtering the content with code before it reaches context, put the link in the user message and declare the web fetch tool as `web_fetch_20260318`. With the Python SDK for the Messages API:

```python
client = anthropic.Anthropic()

response = client.messages.create(
    model="claude-opus-5-6",
    max_tokens=4096,
    messages=[
        {
            "role": "user",
            "content": "Fetch the content at https://example.com/research-paper and extract the key findings.",
        }
    ],
    tools=[{"type": "web_fetch_20260318", "name": "web_fetch"}],
)
print(response)
```

That filtering step is called dynamic filtering. For plain retrieval without it, use `{"type": "web_fetch_20250910", "name": "web_fetch", "max_uses": 5}`, where `max_uses` caps the fetch count.